**Connection check on my Claude Enterprise MCP tunnel didn't match the expected output. Is the fix always a reinstall?**

No. Each bad result from searching the `tunnel-client` log, and from listing the gateway pods on Helm, has its own follow-up:

- **No `relay authenticated` line, even after repeating the search:** follow the case "The tunnel client never connects."
- **A Helm pod that stays below `2/2` under `READY`:** follow "A rollout doesn't finish."
- **A route name missing from the `relay authenticated` lines:** add the route.
- **An `at capacity` line:** follow "The tunnel is at capacity."

The last one has an exception. An older `at capacity` line from a Helm pod that shows `2/2` doesn't call for that procedure. On a research preview tunnel, these checks require release 3.0.0 or later.